**Q: One generic tool that proxies my whole REST API. OK for Anthropic's connector directory?**

Not if it handles both reads and writes. When you submit an MCP connector to Anthropic's directory, a single tool that accepts both safe and unsafe HTTP methods is rejected. Safe methods are ones such as GET, HEAD, and OPTIONS. Unsafe methods are ones such as POST, PUT, PATCH, and DELETE.

The standard example of what not to ship is a catch-all `api_request` tool with a `method` parameter, because the same tool can fetch a record on one call and delete it on the next. Put the safe operations in a read-only tool and move the unsafe ones into one or more write tools.